**Telemetry reaching the collector by two routes**

An observability engineer sees app events from Claude Desktop on 3P arriving at her team's collector, while the Claude Code metrics and logs never show up.

OpenTelemetry export to an organization's collector takes two paths. The app's own events use the app proxy: the one from `egressProxyUrl` or `egressProxyPacUrl` if set (Claude Desktop 1.44121.1 or later), otherwise from the OS proxy settings, with PAC (proxy auto-configuration) rules applied per request. Claude Code metrics and logs use the same single proxy as inference, resolved for the inference endpoint.

Under a PAC script those can differ. The script may send the collector's host direct or to one proxy for app events, while Claude Code data goes through the inference proxy. She finds out which proxy serves the inference endpoint and asks the network team to allow the collector's host on it.